Two messages in Claude Code 2.1.311 clarify what is on the local machine. When a compacted cloud session loads from its last compaction, the local copy lacks the messages that were summarized, and `/teleport` and `claude --teleport` now warn about it. The other message states that only data on this computer is deleted and nothing stored by Anthropic is, and it comes from `claude purge`.